Comparing 300 product sheets against a price list takes a veterinary supply wholesaler's agent about twenty minutes. Its developer worries that a stuck job could keep going all day, and she has started sketching a watchdog timer of her own.

In Claude Managed Agents (beta), this kind of batch is a dynamic workflow run: the agent writes a workflow that spreads the work across many agents. A run's lifetime is 24 hours by default, and the agent can set a shorter one. She asks for that in the agent's `system` prompt:

```text
Give the run a one-hour time limit.
```

One hour suits her job because it is three times the expected twenty minutes. The limit to ask for is a few times longer than the work should take, and it has to stay under 24 hours.